A market research firm has an agent that has spent days in one conversation compiling a supplier report. It runs on Claude Haiku 4.5 in self-hosted Claude Managed Agents 0.20.0, and the operations lead intends to go back to 0.16.x tonight and let the agent finish tomorrow.

The order should be reversed. On 0.16.x or earlier, a Claude Haiku 4.5 session with more than 200,000 tokens of history ends permanently at its next turn. If the report's session is past that size, asking it to continue after the rollback would end it for good.

While 0.20.0 is still running, the lead should identify long Claude Haiku 4.5 sessions and finish any task that the firm needs from them. The redeploy to 0.16.x or earlier comes after that work is done.